**Getting the Agent Proxy program onto its VM**

To put the program for Claude Code's self-hosted Agent Proxy, a public beta, on its Linux VM, you need three things: the proxy's account, the full path to the `claude` that belongs to that account, and the location of the file holding the Agent Proxy key. A VM that reaches the network through an egress proxy also needs its egress proxy settings in place first. With those ready, open your own terminal on the VM and use the `download` subcommand:

```bash
sudo -u agent-proxy -H /var/lib/agent-proxy/.local/bin/claude self-hosted-agent-proxy download --key-file /etc/agent-proxy/agent-proxy-key
```